The Anthropic Software Directory Terms require assurances about rights and accuracy from anyone who submits Software (an MCP server, Skill folder, plugin, app, or other software, container, or data) to an Anthropic directory, repository, surface, or similar offering. The submitter represents and warrants that they have, and will maintain, all rights necessary to provide the Software to users and to grant the rights that the terms describe. They also warrant that any information given to Anthropic will be accurate and up-to-date.